**Q: Python MCP client. How do I get every prompt the server has?**

Call `list_prompts` on the session and return the `prompts` array from the result. In MCP (Model Context Protocol), a prompt is a set of user and assistant messages that the server defines for clients to use, and this method on your client class retrieves all the available ones:

```python
async def list_prompts(self) -> list[types.Prompt]:
    result = await self.session().list_prompts()
    return result.prompts
```

The session call is awaited, so the method is declared `async`. The value that comes back from the session is a result object, and the list of `types.Prompt` items is in `result.prompts`, which is what your method returns to its caller.